A team lead named Tomás is estimating a sprint. His developer finished the Claude Academy course "Building with the Claude API", where both halves of a tool connection get written, and has filed two tickets: one for the side that offers tools and one for the side that uses them. Tomás wonders whether every project needs both.

Usually it does not. With the Model Context Protocol (MCP), most real-world projects implement either an MCP client or an MCP server, not both. The server offers functionality such as tools, and the client lets an application communicate with a server and access that functionality. The course builds the pair in one project only so that learners can see how the two work together. Tomás should ask which role the product plays. If it consumes tools from an existing MCP server, the client ticket is the one to keep.